# Questions from Members About Computer Use in Claude Team and Enterprise

Computer use is a beta feature that lets Claude work in apps a member approves. These answers follow Anthropic's changelog entry of November 20, 2026 and its December 10 update.

**Why don't I have it?**
On Team and Enterprise plans it is off by default. Owners and Primary Owners are the ones who can turn it on or off. Your organization may also be among those for which it isn't available, a group that includes organizations with customer-managed encryption keys, FERPA or K-12 settings, the HIPAA-ready configuration, or Zero Data Retention for Claude Code.

**Where did it work when the beta was announced?**
In November it ran in the new Claude experience, where "Chat and Cowork unified" is turned on. It did not run in Claude Code or in tasks begun with the separate "Cowork" option.

**Can I use it in Claude Code now?**
Yes, as of the December 10 update. Mac users have it both in the Code tab of Claude Desktop and in the terminal. For Windows, the update lists the Code tab of Claude Desktop.

**Can my organization restrict which apps Claude uses?**
Owners and Primary Owners can change the App access lists, which block or allow apps. Anthropic cautions that these lists have gaps.

**Is Claude isolated from my apps while it works?**
No. Anthropic's warning reads: "There's no sandbox between Claude and a member's apps, and what's on screen could lead Claude to take unintended actions."